**Q: Same prompt, new model, and the replies grew. Did something break when we switched from an older Opus to Claude Opus 5?**

Nothing broke. Longer user-facing responses are the default for Claude Opus 5 compared with prior Opus models. The fix is to state the length you want in the prompt, and the instruction can be small: a short conciseness instruction is effective. A line such as "Keep responses focused, brief, and concise." is a good start, and you can add that disclaimers and caveats should stay short. Don't rely on the effort parameter for this job. Effort controls how much Claude Opus 5 thinks, so lowering it does not reliably shorten what the user sees.